A developer who wants to know whether a dependency version bump is safe or calls for refactoring gets that answer in an automatically created upgrade pull request, through Semgrep's breaking change analysis. Ranking an issue in auth or payments code above one in a low-risk component is the work of file sensitivity classification. Turning instructions written in natural language into deterministic Semgrep rules falls to rule-writing. All three run on large language models such as Claude, according to Anthropic's Semgrep case study.